Claude Models on Google Cloud (Anthropic managed) has its own path for setting up a customer-managed key (CMEK), the key you hold that Anthropic uses to encrypt your data. Start in the Google Cloud console and open the Claude Console from there. Then follow the steps for your own key in "Add cloud resources". The role you need is `roles/claude.admin` rather than Organization Admin, and a bucket isn't required to use a key.